**Picking a framework by MCP event delivery mode**

The delivery mode that an agent needs for the Model Context Protocol (MCP) Events extension (`io.modelcontextprotocol/events`) narrows the choice among three frameworks in the community-maintained Extension Support Matrix. Polling is available in fast-agent and mcp-use but not in Eve. Push is available in fast-agent and in neither of the other two. Webhooks work in mcp-use and Eve but not in fast-agent. The matrix adds that most listed implementations follow the draft from before SEP-3415 reached Final.